**I was skimming the tool list for MotherDuck in the Claude marketplace and I think I saw more than one query tool. Did I read that right, or is there just a single one?**

You read it correctly. The MotherDuck integration, which connects AI assistants to a user's MotherDuck data warehouse, has two query tools on its Claude marketplace listing: `query` and `query_rw`. They appear as separate entries. Between them in the list is a third tool, named `ask_docs_question`, which is also part of the integration.